**Q: On Windows I always pressed alt+m to switch modes in Claude Code, and an old cheat sheet still says that. Did the shortcut change?**

It did, for the native installation. Claude Code 2.0.31, released on October 31, 2025, made shift+tab the mode-switching shortcut on the Windows native installation, replacing alt+m. Your cheat sheet reflects the earlier binding, so update it to shift+tab if you use the native install. The change was listed for that installation type specifically. An unrelated addition shipped in the same version for people who use Claude Code through Vertex: 2.0.31 added support for Web Search on Vertex, limited to supported models.